Uploading files and making edits are both possible in one localhost web chat built for Claude Code. Anyone testing with that iMessage-style chat has these two features available while checking the channel notification flow. The chat comes from Fakechat, a plugin listed in the Claude plugin marketplace on claude.com.